**Getting three independent perspectives on a design in Claude Code**

To have a CLI tool design examined from UX, technical architecture, and devil's advocate angles at once, tell Claude Code in plain language what the task is and ask it to spawn three teammates with those roles. None of the roles has to wait on another, which makes the request a good fit. Claude fills a shared task list (in sessions with the Task tools), launches the teammates, lets them explore, and combines what they found. This is how an agent team begins; the experimental feature must first be enabled with `CLAUDE_CODE_EXPERIMENTAL_AGENT_TEAMS=1`.